**Five recording states in Zoom's Windows Meeting SDK**

Five states cover a recording in the Zoom Meeting SDK on Windows, as listed by the Zoom plugin's local-recording guide in Anthropic's knowledge-work-plugins repository. A started recording is `Recording_Start`, a stopped one is `Recording_Stop`, and a paused one is `Recording_Pause`. A disk full error appears as `Recording_DiskFull`, while `Recording_Connecting` means the connection to the recording service is being made. All five belong to the `RecordingStatus` enum, which the recording event listener receives for local recording status changes:

```cpp
virtual void onRecordingStatus(ZOOMSDK::RecordingStatus status) override;
```